`anthropic.BetaJSONOutputFormatParam` accepts a pointer to a struct variable in its `Schema` field in the Claude Go SDK. This sets up structured outputs, which make Claude's response follow a schema. The SDK generates a JSON schema from the struct, which carries `json` tags, transforms it, and unmarshals the response into the same variable. Struct schemas are in beta, so the call is `client.Beta.Messages.New`.

```go
type ContactInfo struct {
	Name  string `json:"name"`
	Email string `json:"email"`
}

var contact ContactInfo
_, err := client.Beta.Messages.New(context.Background(), anthropic.BetaMessageNewParams{
	Model:     anthropic.ModelClaudeOpus5_6,
	MaxTokens: 1024,
	Messages: []anthropic.BetaMessageParam{
		anthropic.NewBetaUserMessage(anthropic.NewBetaTextBlock("Extract: John Smith (john@example.com)")),
	},
	OutputConfig: anthropic.BetaOutputConfigParam{
		Format: anthropic.BetaJSONOutputFormatParam{Schema: &contact},
	},
})
```